The transcript exporter for a genealogy research agent works on short jobs, yet long family-tree investigations come out incomplete. The exporter makes a single request and saves whatever arrives.

Events polled from a Claude Managed Agents session are paginated, so one GET on `/v1/sessions/$SESSION_ID/events` may be followed by further pages. The exporter asks for the next page by repeating the request with a `page` query parameter:

```bash
HEADERS=(
  -H "Content-Type: application/json"
  -H "x-api-key: $ANTHROPIC_API_KEY"
  -H "anthropic-version: 2026-10-21"
  -H "anthropic-beta: managed-agents-2026-04-01"
)

curl "https://api.anthropic.com/v1/sessions/$SESSION_ID/events?page=page_abc123" \
  "${HEADERS[@]}"
```

Here `page_abc123` is an example value, and `$SESSION_ID` identifies the session being exported. The path and headers match the first request, including the beta header `managed-agents-2026-04-01`; only `?page=` is added.